**Two things to delete from a TypeScript tool runner setup**

Cleaning client-side compaction out of a TypeScript project that moves to Claude API version `2026-10-21` involves an option and possibly an import. The compiler points to the option, flagging it as an unknown property because the tool runner's parameters type does not include it. The import refers to a module the SDK has removed. Look for `compactionControl` in `toolRunner` calls and for `@anthropic-ai/sdk/lib/tools/CompactionControl` in import statements, and use server-side compaction instead.